**The template comments keep saying "the Console" and "contact Anthropic", but our `OrganizationId` came from our software provider. Who do I actually talk to?**

Talk to the provider. When another company gave you the `OrganizationId` for an Enterprise Frontier Safeguards (EFS) S3 bucket, every place where the CloudFormation file mentions the Claude Console or sends you to Anthropic means that company instead.

There are two handoffs. Before you deploy, give it your AWS account's ID, the bucket's name and the AWS region. After the deploy, tell it that you have finished. The company registers the bucket, and the company, not you, presses "Test setup", the check of the bucket's configuration and roles. It also holds the `uprof_` user profile ID that you add to the command as `UserProfileId`.